Test users are the only people who can sign in to a new Sign in with Claude OAuth app (beta) while it's in testing, the state it starts in before you publish it. Whoever created the app is a test user automatically. Everyone else has to be added, and colleagues are no exception. Open the app's **Settings** tab in the Claude Console and find **Test users**. Enter each person's Claude account email address, click **Add**, and finish with **Save changes**.